A refusal and a run of failing requests look like unrelated problems on a Claude Enterprise MCP tunnel, but both can come from the kind of certificate authority (CA) you supplied. Refusal by Anthropic is what happens to a publicly trusted root. Failure of each request after an error-free upload is what happens when an intermediate is the tunnel's only CA. Both CAs miss the type requirement, which is a private, self-signed root.